The agent's system prompt is where you name a collection directory for final deliverables in a self-hosted Claude Managed Agents environment (beta). Give the full path, and choose a location that the worker's file tools can write to. With `/workspace` as the working directory, `/workspace/outputs` qualifies. A location outside the working directory works only with an SDK worker, and it must be added to `allowed_roots` in Python, `allowedRoots` in TypeScript or `AllowedRoots` in Go.